`client.organization.plugins.update` in the Anthropic Python SDK is the remedy when the Claude Enterprise Plugins API stores an upload to an unpinned plugin but does not serve it. This is rare, and it can happen while a version saved in claude.ai waits for its scan. Pass the new version's ID as `served_version_id`:

```python
client = anthropic.Anthropic()

plugin = client.organization.plugins.update(
    "plugin_01Hq3vX8kZcN2mB7pR4tY9wL",
    served_version_id="pluginver_01Jd5sK2nQ8wE4rT6yU1iO3p",
)
```

The call also pins the plugin. A pin cannot be removed through the API or in claude.ai, and later uploads are no longer served automatically.